**Runbook: reconstructing a Claude Managed Agents run the next morning**

Use this when an overnight Managed Agents session gave a poor result or stopped early, and someone needs to know what happened.

**Precondition: the session still exists.** A session left in place after its run is the debugging record that the Console session viewer shows, so the job that launched it should not routinely archive or delete it. Open it in the viewer, or list its events with `GET /v1/sessions/{id}/events`.

**Check 1: why did it stop?** Find the last `session.status_idle` event. Its `stop_reason` explains the stop and the kind of action expected from the user:

```json
"stop_reason": {
  "event_ids": ["sevt_123"],
  "type": "requires_action"
}
```

Here the session did not finish; it was waiting for the user to act.

**Check 2: did any model request fail or grow large?** Scan the `span.model_request_end` events. Each has an `is_error` flag, a `model_request_start_id`, and a `model_usage` object meant for cost tracking and efficiency analysis:

```json
"model_usage": {
  "cache_creation_input_tokens": 0,
  "cache_read_input_tokens": 6656,
  "input_tokens": 3571,
  "output_tokens": 727
}
```

Comparing these four counts across requests shows where tokens went.

**Check 3: was the history summarized?** An `agent.thread_context_compacted` event marks the point where the conversation history was condensed into a summary to fit the context. Its `pre_compaction_tokens` value indicates how much was squeezed. Note where it falls relative to the output under investigation.

**Afterwards.** Leave the session where it is so that others can review the same record.